Helen, a school administrator, has seen colleagues working with Claude in the workspace but has no idea what it could do for her. She has been guessing at requests and can't tell which ones are within its reach.

The quickest route in Claude Tag is to ask Claude directly in a direct message (DM), which is the easiest place to find out what Claude knows and can do for your work. Two questions make a good start:

```
What do you know about me, and what sorts of things can you do for my work?
```

```
What can you access from here?
```

The second question matters because access in a DM is specific. Claude can use Helen's calendar, email, and files through her own connectors, public channels that she names, and whatever she attaches or pastes.